Taking inventory, checking one file's details, removing a file and retrieving its content each map to a single method in Anthropic's TypeScript SDK, `@anthropic-ai/sdk` (version 0.119.0 or later, no beta header). The files in question are those stored with the Claude Files API, a feature not offered on Amazon Bedrock or Google Vertex AI.

| Goal | Call |
|---|---|
| Enumerate the stored files | `client.files.list()` |
| Read one file's metadata | `client.files.retrieveMetadata(fileId)` |
| Remove a file | `client.files.delete(fileId)` |
| Fetch a file's content | `client.files.download(fileId)` |

Only the listing call works without a file ID; the other three act on one specific file.